# Design note: planning around the cross-organization credential block in Claude Code cloud sessions

**Context.** Anthropic-hosted Claude Code cloud sessions with **None** or **Limited** network access block some Claude API calls made with another organization's credential. Claude Console API keys are treated that way, because sessions run in the claude.ai organization.

**Schedule.** The block starts the week of December 14, 2026 and includes Messages, Files, and Managed Agents requests, plus scheduled task triggers. From January 13, 2027 UTC it also includes Admin, Analytics, and Compliance API requests. A reporting script that calls only the Analytics API should be planned against the January date, and a script that sends Messages requests against the December one.

**Option rejected: allow every organization.** Turning on **Allow API keys and sign-ins from any organization** for the claude.ai organization that runs the sessions lets them use any organization's keys. The setting isn't recommended. Every member loses the security protection that blocks other organizations' credentials, and the affected products include:

- Claude Code cloud sessions and cloud scheduled tasks
- Cowork cloud sessions that a person, a schedule, or a trigger starts
- Claude Tag in Slack
- Code execution in Claude chats

**Option chosen: name one organization.** Where the **Capabilities** page shows the **Trusted organizations for sandboxes** list, programs that must run in a session rely on it, with only our trusted Console organization added.

**Known gap.** Listing an organization doesn't unblock scheduled task triggers. They remain blocked for listed organizations, so any code that sends them runs outside the session.